The lifecycle status of Claude Opus 4.8 reads "Active (legacy)". Anthropic released the model on May 28, 2026, and it remains available to developers. It is no longer the current Opus model, however, because that position belongs to Claude Opus 5.6. Anthropic suggests that anyone using Claude Opus 4.8 consider migrating to Claude Opus 5.6.